# Questions and answers: where Claude Code data is stored

**How is data stored when Claude Code uses the Anthropic API?**
It is protected by AES-256 disk encryption at the infrastructure level. With Zero Data Retention enabled, there is no server-side persistence. Zero Data Retention is open to qualified accounts for Claude Code on Claude for Enterprise, is not included in the standard Enterprise plan, and is switched on per organization by the account team.

**Is the answer the same on Microsoft Foundry?**
It varies with the deployment's hosting option, either Hosted on Azure or Hosted on Anthropic. Requests to a Hosted on Anthropic deployment are routed to Anthropic infrastructure with AES-256 disk encryption.

**What does an Anthropic-hosted cloud session keep?**
Your repository is cloned into an isolated virtual machine (VM) for that session, and Anthropic stores the transcript so you can return later. Your account type's retention and usage policies apply to code and session data. Prompts, code changes, and outputs are treated under the same data policies as local Claude Code usage.

**Do GitHub credentials sit inside that VM?**
They do not. Anthropic stores them encrypted on its servers, and an Anthropic proxy adds them on the server side as GitHub traffic from the VM passes through.

**Where does a `/feedback` report sent to Anthropic end up?**
It travels encrypted via TLS and lands in Google Cloud Storage, where stored data is encrypted at rest by default. A GitHub issue in the public repository is optional.